A language-tutoring service sends requests to the Claude API and keeps Microsoft Foundry as a second route. Its router treats a refusal like any other failure and moves the retry to Foundry, carrying along the credit token from the refusal. The result is a 400 `invalid_request_error`:

```text
fallback_credit_token: was issued on a different platform
```

Fallback credit is in beta on both platforms (header `fallback-credit-2026-07-01`). It allows a refused request to be retried on another model without paying to cache the conversation twice. Support on both sides doesn't make a token portable, and this error reports that the token came from another platform.

The team can choose either of two paths. The router can keep the retry on the platform that issued the token, the Claude API in this case. If the retry has to go to Foundry, the router should drop the token from the request.